"Allow members to export their own data" is an organization setting on Claude Team and Enterprise plans. Once an organization Owner or Primary Owner turns it on, members can export their own chats by going to Settings > Privacy and clicking "Export data". Until it is on, members can't run their own export. A member who doesn't see the "Export data" button should ask an owner whether the setting is enabled.